**429 from Security posture results. How do I tell which limit I hit?**

Read `error.message`. Calls to the Compliance API's `GET /v1/compliance/organizations/{organization_id}/security_posture` fall under two limits: the rate limit shared across the Compliance API, and a lower one that belongs to this endpoint. Using up either produces the same status and type, 429 `rate_limit_error`, and the message says which of the two it was.

The remedy is identical in both cases: wait for `retry-after` before sending the request again. Because the endpoint's own limit is the lower one, a pace that stays within the shared limit can still be too fast here. Each call reads a single organization, so a job that covers many linked organizations sends one request for each.